**Claude API streaming: which event means "done"?**

That depends on what has to be done. A `content_block_stop` event ends only the current content block, which may be a thinking block, a redacted thinking block or a text block. A `message_stop` event ends the whole message. With extended thinking on Claude Sonnet 5.5, one response can contain a thinking block and then a text block holding the answer, so treating the first `content_block_stop` as the finish could cut you off before the answer. Wait for `message_stop` instead. In the Anthropic Python SDK, with `stream` opened by `client.messages.stream(...)`:

```python
for event in stream:
    if event.type == "content_block_stop":
        print("--- Finished block ---")
    elif event.type == "message_stop":
        print("\n--- Message complete ---")
```